**How does a task on a Notion board actually get to Claude, and how does Claude know anything about my project?**

In the workflow that Notion built on Claude Managed Agents (Anthropic's APIs for cloud-hosted agents), the handoff happens through the task's status. A team creates a task and moves it to "ready to start," and Notion then invokes a Claude session. Before getting to work, Claude picks up context from connected pages, design systems, API docs and product requirements documents. So the sequence, as Anthropic's case study describes it, is task creation, the status change, the session, context gathering, and then the work itself.